A freelance paid-search consultant has a client whose campaigns already run on Google, and the client now wants them on Bing too. He also worries about a tool changing budgets without his say. Microsoft Ads by Markifact, a plugin in the Claude marketplace, addresses both concerns, according to Markifact's listing. The listing says the plugin's Microsoft Ads (Bing Ads) MCP imports from Google Ads and builds Search and Performance Max campaigns. It also says the MCP manages budgets, bids, keywords and negatives, and runs reports and audits. On the consultant's worry about control, Markifact states: "Every change waits for your approval." Going by that claim, an imported campaign or a new bid would wait for him to approve it.